An AWS admin reviewing a request to link an account to Anthropic will find that the access granted is one role with one permission, namely reading the role's own definition. The setup appears in the Verification Portal, where the person linking supplies the 12-digit account ID, clicks **Next**, and responds to **Which kind of AWS account is this?** The role's name is `AnthropicVerification`.